**Keeping the final say over pushes and deletes**

Tomás wants Claude Code to work unattended but always check with him before pushing or deleting directories. An ask rule that matches on a command's content fits. In auto mode, where a classifier model reviews actions instead of him, a rule such as `Bash(git push *)` falls back to a permission prompt.

Recursive deletes can take an extra step. In the main conversation of an interactive session, the classifier can block `rm -rf` or another recursive delete before the ask rule's prompt appears. When Tomás really intends to remove an old build folder and this happens, he approves twice:

1. He allows the delete from the prompt that says auto mode blocked it.
2. When Claude retries the delete, he approves it at the ask rule's prompt.